**Q: My agent's conversations get long and fill up with stale tool output. Can the Claude API drop that, and will it interfere with my caching?**

Context editing handles this. It trims a long conversation by clearing old tool results or thinking blocks that the model no longer needs, and on the 5.5 models it leaves earlier thinking valid.

It does interact with prompt caching, the feature that stores already-seen content so later calls skip reprocessing it. Each clear restarts the cache at the point where content was cleared, so the next call reads everything after that point cold. You send fewer tokens afterward but lose the cache read for that stretch on the next call. Measure the net effect on latency with your eval before adopting it.